The `artifacts` and `cache` blocks close out the AWS Amplify YAML file for the Claude Customer Support Agent quickstart, and both are nested under `frontend`. In `artifacts`, `baseDirectory` is set to `.next` and `files` uses the pattern `"**/*"`. In `cache`, two paths are listed: `.next/cache/**/*` and `.npm/**/*`.

```yaml
artifacts:
  baseDirectory: .next
  files:
    - "**/*"
cache:
  paths:
    - .next/cache/**/*
    - .npm/**/*
```